**How to draw, verify and record a train/test split**

These steps apply when a Claude-powered app is hill-climbed (improved round by round against a fixed eval) using two sets: *train*, whose transcripts an analyzer reads to propose changes, and *test*, which is held out.

**Step 1: draw at random.** Stratify by `tags[0]`, the first tag on each case. Never use baseline scores to assign cases. A train set chosen for low scores shows the analyzer only pathological cases, so it tunes for the tail, and those cases drift back toward the mean on a re-run regardless.

**Step 2: compare the means.** After the baseline run of the unmodified app, calculate the mean score for train and for test. Agreement within noise means the split is usable. Otherwise re-draw it, and do so before round 1.

**Step 3: record the IDs as the results file spells them.** The IDs stored in `_state.json` must match the `prompt_id` field in `baseline/results.jsonl` exactly. Suppose a case is named `refunds/007` and the runner sanitizes IDs for file paths, so that its row holds:

```json
{"prompt_id": "refunds_007"}
```

That runner keys its rows on the sanitized form, so `refunds_007` is the value to record.

**Step 4: leave it alone.** The split is fixed once and stays the same for every round that follows.

**What a score-based draw looks like later.** If train posts a healthy gain while test does not move, suspect the draw. That combination is the signature of a train slice selected for low baseline scores.